**The name argument of @mcp.tool**

The `name` passed to `@mcp.tool` in the MCP Python SDK (version 1, `FastMCP`) is the name of the Model Context Protocol (MCP) tool, and it does not have to equal the name of the Python function below it. In this example the function is `read_document`, while the tool is exposed as `read_doc_contents`:

```python
@mcp.tool(
    name="read_doc_contents",
    description="Read the contents of a document and return it as a string."
)
def read_document(
    doc_id: str = Field(description="Id of the document to read")
):
    return docs[doc_id]
```

Here `mcp` is the `FastMCP` server, `Field` is imported from Pydantic, and `docs` is a dictionary of documents.